Personal Microsoft accounts on outlook.com, hotmail.com, or live.com can be connected to Claude on four plans: Free, Pro, Max, and Ultra. Those same plans also accept work or school accounts such as you@yourcompany.com. Users on Team or Enterprise plans are limited to work or school accounts. These account rules apply to the Microsoft 365 plugin on the Claude marketplace.